A middle school science teacher skims plans in the five minutes before class, and long blocks of prose slow him down. He is not alone: the `k12-lesson-differentiation` skill, one of the agent skills Anthropic publishes for Claude for Teachers, says teachers consistently flag dense walls of text. Its output contract therefore imposes density rules as hard requirements on every document, under the principle "Structure beats prose." A paragraph may hold no more than 3 sentences. Anything longer gets split, turned into a list, or laid out with parallel items side by side. Bullets have their own limit: each is a fragment carrying one idea in about 15 words or fewer, and clauses are never chained together with semicolons. These limits cover the teacher plan and the student worksheets alike.